**Q: Strange one: `ant profile list` shows the asterisk on `admin` in a window where I never logged in as admin. How?**

You probably ran this in another shell:

```bash
ant auth login --profile admin --admin
```

Besides signing you in to your Claude Console organization with the `org:admin` scope, that command makes `admin` the `ant` CLI's active profile. The active profile isn't limited to the shell that ran the login, and your other shells use it too.

This matters because clients in those shells that use the active profile, such as the `ant` CLI, can run as an admin until you switch back. When your admin work is finished, reactivate the earlier profile, for example with `ant profile activate default` if it was `default`.